`memo_task.md`, the Research Desk's weekly memo prompt in Anthropic's anthropics/cwc-workshops repository (workshop sample code for Claude Managed Agents), lists three things the memo covers: which companies filed since the last memo and what changed, the two or three themes moving across the watchlist, and which existing desk notes are now stale and should be refreshed next. If nothing on the watchlist has filed since the desk's notes were written, the memo says so and stays short.